While testing a study-guide generator, a developer wants a small script that echoes the quiz-writing helper's replies and exits when the helper stops to wait.

In Claude Managed Agents (beta), that helper works in a session thread, and the Python SDK can stream the thread's events:

```python
with client.beta.sessions.threads.events.stream(
    thread.id,
    session_id=session.id,
) as stream:
    for event in stream:
        match event.type:
            case "agent.message":
                for block in event.content:
                    if block.type == "text":
                        print(block.text, end="")
            case "session.thread_status_idle":
                break
```

The call takes the thread's ID first and the session's ID as `session_id`. For each `agent.message`, the loop prints the `text` blocks found in `event.content`. It breaks on `session.thread_status_idle`, which means that the agent is awaiting input. Earlier events are not replayed on this stream, so replies from before the connection opened must be listed separately.